To look up a run of a Managed Agents deployment in Rust, do not search under `deployments()`, because the Anthropic Rust SDK gives runs an accessor of their own. One run comes from a GET on `/v1/deployment_runs/{deployment_run_id}`, made by `retrieve(DeploymentRunRetrieveParams)`, as a `BetaManagedAgentsDeploymentRun`. A page of runs comes from a GET on `/v1/deployment_runs`, made by `list(DeploymentRunListParams)`, as `Page<BetaManagedAgentsDeploymentRun>`. Both beta methods are reached through `client.beta().deployment_runs()`.

```rust
// params: DeploymentRunRetrieveParams
client.beta().deployment_runs().retrieve(params).await // BetaManagedAgentsDeploymentRun
```